Sam writes a weekly sports newsletter and wants current odds and player statistics for Saturday's matches. The data he trusts sits behind services that charge for each request, and he does not want to pay each one by hand.

In the Circle Skills plugin from the Claude marketplace, the skill for this is pay-via-agent-wallet. Its description says to use it when the user wants to call a paid API, look something up online, search for data, get prices, odds or stats, or use any paid service with automatic payment in USDC, a stablecoin. Sam's request falls under two of those cases, odds and stats, and the automatic USDC payment removes the manual step he wanted to avoid. A request for ticket prices from a paid service would fit the same skill.